A log line in a pottery studio's glaze-recipe tool was meant to print a single word for the reasoning level. It prints a nested structure instead, and the developer does not remember choosing any level.

This is how Claude Managed Agents (beta) reports defaults. When an agent is created, the response echoes the configuration and fills in the `model` fields that were left out. In the documented example, an agent created with `model="claude-opus-5-6"` and no effort or speed setting returns:

```json
"model": {
  "id": "claude-opus-5-6",
  "effort": { "type": "medium" },
  "speed": "standard"
}
```

`speed` is a plain string, while `effort` is an object whose `type` key holds the level. The log line should read `type` from `effort` to print `medium`.